**Q: Our upload pipeline re-compresses the attachment every time a request is built. Nobody edits anything, so why would Claude's reasoning break?**

Re-encoding can produce different bytes from one turn to the next, and so can re-fetching a URL. On Claude API models with preserved thinking, including Claude Haiku 5.5 and Opus 5.5+, each `thinking` block is verified against the messages that preceded it, so changed attachment bytes act like an edit to an earlier turn. The Files API addresses exactly this case: refer to the content by its `file_id`, and its bytes no longer drift between turns. Don't expect savings from it, though. A `file_id` reference does not reduce the tokens an image costs, so downscale before the first send if size is a concern.